**How much can I trust one Messages API call as a live reading of our encryption key's health?**

It trails the real state in both directions. When a customer-managed encryption key stops working, Claude Messages API requests can go on succeeding for up to 1 hour. When you fix the key, an error can linger for a few minutes.

A success therefore means either that the key works or that it stopped working less than an hour ago. If your test request passes after `external_key.failed` arrives from organization webhooks (beta, Claude API), send it again an hour after that event. An error seen in the first minutes after a fix doesn't yet show that the fix failed.